A comment, commit, piece of code, wiki edit, issue or other contribution to Claude Code Action can be removed, edited or rejected if it is not aligned with the community's rules. Doing so is a right and a responsibility of community leaders, who will give reasons for a moderation decision when appropriate. The same leaders must clarify and enforce the standards and respond with corrective action that is appropriate and fair. These duties are set out under "Enforcement Responsibilities" in the Code of Conduct of Anthropic's anthropics/claude-code-action repository.